**I wait for `content_block_stop` before parsing a tool's input, because I figured every block gets one. On one strict call it never came. What happened?**

The call ended unfinished. While streaming from the Claude API with strict tool use (`strict: true` on the tool definition), a call can break off after part of it has already reached you. Its `tool_use` block is then left open, which has three signs: no `content_block_stop` event is sent for it, its input is truncated, and no other block comes after it. Your handler should watch for the end of the stream too, so that it doesn't depend on an event that won't arrive. Don't run the truncated call.